Linked billing, Anthropic's beta feature for paying for Claude usage in a partner's product, charges that usage to the customer's Claude Platform organization under the billing terms the organization already has. The customer can apply an existing Anthropic commitment to the usage or pay as you go. One limit applies: some promotional credits can't be used.